**The validation gate in `package_skill.py`**

A skill, in the sense used by Anthropic's anthropics/financial-services repository, is a folder containing a SKILL.md file and optional bundled resources that extend Claude's capabilities. The repository's skill-creator skill, found in the financial-analysis vertical plugin, supplies a script named `package_skill.py` that turns such a folder into something distributable. Before it builds anything, the script validates the skill automatically, so no separate validation command is needed.

Four areas are checked. The first is the YAML frontmatter, the metadata block at the top of SKILL.md: its format and its required fields. The second covers skill naming conventions and directory structure. The third is the description, which is examined for completeness and quality; skill-creator treats the description as the primary triggering mechanism that helps Claude understand when to use a skill. The fourth is file organization and resource references.

What happens next depends on the outcome. A skill that passes is packaged into a .skill file carrying the skill's own name, such as `my-skill.skill`, with every file included and the proper directory structure kept for distribution. The format is ordinary underneath: a .skill file is a zip file with a .skill extension.

A skill that fails gets no package at all. The script reports the errors and exits, and the author has to correct the validation errors and run the packaging command once more.